`max` effort has wider model support than `xhigh` on Claude Platform. These are the two highest levels of the effort parameter, which controls how many tokens Claude spends. Claude 4.7 and later models take either one. Three more models, Claude Mythos Preview, Claude Opus 4.6 and Claude Sonnet 4.6, take `max` but have no `xhigh`. That completes the list: `max` is not supported on any other model.